Every morning Devon, an operations coordinator at a freight company, flips between his calendar, inbox and team chat to assemble a handwritten to-do list. By noon the list is stale, and the background on who needs what lives only in his head.

The Productivity plugin for Claude suits this routine. It manages tasks, plans the day and builds up memory of important context about a person's work. It syncs with calendar, email and chat to keep everything organized and on track, and those are the three places Devon checks by hand.

He adds the plugin and gets two commands: /memory-management, a two-tier memory system, and /update, which syncs tasks and refreshes memory from current activity. If an admin manages plugins at his company, the plugin may not be available to him yet.